**Getting Claude to answer from graph edges and cite them**

An answer that rests on extracted relations, and not on pretraining, requires telling the model what it may use. The Claude Cookbook's knowledge graph guide opens its message to `claude-sonnet-5-5` with "Answer using only the knowledge graph below. Cite the specific edges that support your answer." The edges, written as text triples, sit between `<graph>` and `</graph>`, and `Question: {question}` closes the message. The Python function `ask()` builds this grounding prompt only when `graph_context` is supplied, and otherwise it sends the bare question.

```python
def ask(question: str, graph_context: str | None = None) -> str:
    if graph_context is not None:
        prompt = f"""Answer using only the knowledge graph below. Cite the specific edges that support your answer.
<graph>
{graph_context}
</graph>
Question: {question}"""
    else:
        prompt = question
```